**Q: If tool search pulls in a deferred tool halfway through a conversation, do I lose my cached prefix? Claude API, prompt caching enabled.**

No. `defer_loading: true` preserves your prompt cache. A deferred tool is excluded from the initial system prompt and loaded when tool search returns a `tool_reference` for it, and that load can happen during a conversation without invalidating an existing cache entry.

Breakpoint placement is the thing to get right. `cache_control`, the property that marks a prompt-cache breakpoint, must go on non-deferred tools, because a tool with `defer_loading: true` can't also carry it. The same applies to the computer use and browser use toolsets: if their members defer, keep `cache_control` off the toolset entry and put it on a tool that isn't deferred.